Which identity creates a session when a schedule, rather than a person, triggers it? On Claude Platform on AWS, it is an IAM role from your own AWS account. Managed Agents scheduled deployments (beta) take that role from the agent, which must have been created with `{"type": "aws_role", "role_arn": "arn:aws:iam::123456789012:role/example-role"}` in its `execution_identity` field. Creation time is the only opportunity to supply it, the Claude Console is not an option, and a role in another account does not qualify.